An administrator wants to know which model and which product account for the company's Claude tokens, but `model` and `product` come back null in every row. He is calling the Claude API's legacy report `GET /v1/organizations/analytics/usage_report` (Claude Enterprise plan, `read:analytics` scope) without any grouping.

Usage rows carry nine dimension fields: `claude_tag_category`, `claude_tag_user_id`, `context_window`, `inference_geo`, `model`, `product`, `rbac_group_id`, `slack_channel_id` and `speed`. Each is populated only when that dimension is listed in `group_by[]`. Once he groups by `model` and `product`, he sees values such as `claude-opus-5-5` and `chat`. Other dimensions give values like `dm` (direct messages in Claude Tag, the Claude product in Slack), `0-200k`, `global` and `fast`.

Grouped rows can still be null, for example `model` on code execution usage. Each bucket reports at most its top 100 groups. New integrations should use `GET /v1/organizations/analytics/usage`.